A team lead at a small game studio wants quicker replies from Claude Code during playtest fixes. Before telling the team which model to pick, he needs to know which ones can go faster and how the extra speed is paid for on their subscription.

The feature is fast mode, a configuration that makes supported models up to 2.5x faster at a higher cost per token. On the Anthropic API, Claude Code supports it on Claude Fable 5.2, Claude Opus 5.5 and Claude Opus 5. It is available for Fable 5.2 and Opus 5.5, while for Opus 5 it is a research preview. It isn't generally available for Opus 5.6, so he should not plan around that model.

On subscription plans, fast mode bills to usage credits only. His team can pick a supported model with `/model claude-opus-5-5` and then run `/fast`.